When a reviewer asks which terms apply to the beta offering that can unlock customer-managed keys (CMEK, encryption keys you hold yourself) on Claude Platform, the answer is the customer's own agreement with Anthropic. Examples of such an agreement are the Service Specific Terms, the Commercial Terms of Service and the Internal use only terms. The offering in question is Enterprise Frontier Safeguards (EFS). It isn't the only path to CMEK, since Enterprise Data Controls also provides access.